**What revokes a whole workspace's OAuth tokens**

One action in your Claude organization can revoke all the OAuth tokens running in a workspace, with no way to reverse it: archiving that workspace. For a product on Claude Platform's Linked billing beta, this matters as soon as the first customer has linked, because requests using customers' access tokens all run in one place. The workspace to leave alone is the one selected as the OAuth app's default workspace.